An IT administrator named Grace runs a dozen older Model Context Protocol (MCP) servers for internal tools. A host application team plans to attach extra tracking metadata to requests so that results can be fetched later, and she worries that her untouched servers will break.

That tracking feature is MCP tasks, and the proposal that introduced it, SEP-1686 (created 2025-10-20), stated that it brought no backward incompatibilities. Existing requests work identically with or without task metadata. Servers that don't understand tasks process requests normally. The design required neither protocol version negotiation nor capability declarations.

Those guarantees describe the design as accepted, and later protocol changes aren't reflected in it. The draft specification moves tasks into the `io.modelcontextprotocol/tasks` extension (SEP-2663), so Grace should confirm present behavior against the current MCP specification.